Exit statuses 78 and 1 from `claude self-hosted-agent-proxy run` mark two kinds of startup failure in Claude Code's self-hosted Agent Proxy. Status 78 is a refusal that no restart fixes, such as a missing Agent Proxy key or a mistyped `run` command. Status 1 covers any other failure, meaning one that is neither such a refusal nor a setting problem reported as status 2. Examples of status 1 are a failed download and a CA (certificate authority) file that the proxy can't load.